Ownership in Claude Docs belongs to the person who creates a doc, which is a rich-text document saved to a Claude account. Anyone the owner shares the doc with can view it, comment on it, or edit it. Claude Docs attributes every change to whoever made it, and that holds for edits made by a person as well as edits made by Claude.